**Test plan: a TypeScript handler for user profile events**

Anthropic doesn't send user profile events, since their delivery under organization webhooks (a Claude API beta) isn't live. A handler can still be tested with fixtures that copy the event format:

```json
{
  "type": "event",
  "id": "whe_4f2a9c1e7b3d5a8f0e6c2b9d1a7f3e5c",
  "created_at": "2026-10-15T17:02:41Z",
  "data": {
    "type": "user_profile.enforcement_action_opened",
    "id": "uprof_011CZkZCu8hGbp5mYRQgUmz9",
    "enforcement_action_id": "enac_011CZkZEq4TnWb7xLfRgPm2v",
    "organization_id": "org_011CZkZBj9RsYd3wNcHvKq6t"
  }
}
```

**Case 1: the right ID is used.** The fixture has two fields named `id`. The outer one identifies the event, and `data.id` identifies the profile. Assert that the handler looks up `uprof_011CZkZCu8hGbp5mYRQgUmz9` through `client.userProfiles.retrieve()`, the TypeScript SDK call for `GET /v1/user_profiles/{id}`.

**Case 2: details come from the profile.** The payload holds identifiers only, with neither the enforcement action (a restriction or ban) nor the profile inside. The handler should fail this test if it tries to read a reason from `data`.

**Case 3: order is reversed.** Feed `user_profile.enforcement_action_resolved` first and the opened event second, with the stubbed profile showing no open action. Events can be delayed or shuffled, so the outcome must match the profile in both runs.

**Case 4: the profile has moved on.** An event is sent only after the profile reflects the change, which means that retrieval shows that change or a newer one. Stub a profile that no longer lists the `enac_` ID from the event, and confirm that the handler accepts it.

**Case 5: the profile is gone.** Stub a `404`, which signals deletion. The handler should stop waiting for a resolved event, because deleting a profile ends its open actions without one.